Two questions about Claude Code's Agent Skills have opposite answers. Are the ready-made PowerPoint, Excel, Word and PDF packages there? They are not available in Claude Code. Does the product arrive with any Skill already included? Yes: its set of built-in commands and Skills contains an open-source one that comes bundled, called the Claude API skill.